**Project Tools and Sequence Tools in the Gem MCP: A Comparison**

The Gem MCP connects Gem recruiting data to Claude, and its Claude marketplace listing shows 24 tools in all. They span people, applications, jobs, openings, tasks, projects, sequences, metrics, saved reports, dashboards and widgets. Ten of the 24 are named for two kinds of Gem object, projects and sequences, and the two sets run largely in parallel.

| Verb or subject in the name | Project tool | Sequence tool |
|---|---|---|
| get | `get_project` | `get_sequence` |
| save | `save_project` | `save_sequence` |
| archive | `archive_project` | `archive_sequence` |
| edit enrollment | `edit_project_enrollment` | `edit_sequence_enrollment` |
| edit stages | none listed | `edit_sequence_stages` |
| get tokens | none listed | `get_sequence_tokens` |

**What the two sets share.** Each of the four project tools has a sequence counterpart built on the same pattern. Both objects have a get tool, a save tool, an archive tool and a tool for editing enrollment.

**Where they differ.** Sequences have six tools to the projects' four. The two extra ones are `edit_sequence_stages` and `get_sequence_tokens`, and no listed project tool mentions stages or tokens.

**How they stand out from the rest.** All three tools in the Gem MCP whose names start with `edit_` belong to projects or sequences: `edit_project_enrollment`, `edit_sequence_enrollment` and `edit_sequence_stages`. The same holds for both `archive_` tools, `archive_project` and `archive_sequence`. Neither object has a listed tool that begins with `delete_`.